Finding out why an MCP server was missing got easier on July 24, 2026, in Claude Code 2.1.219. A server that failed to connect showed its HTTP status and error text in `/mcp` and in `claude mcp list`. Config values that began or ended with hidden whitespace drew a warning. An `--mcp-config` entry skipped by config validation produced a startup warning in terminal runs, and in headless runs using stream-json the init event reported such entries in `mcp_server_errors`.